**When the same tool runs several times in one trace, I've been matching calls to results by timestamp. Is there a proper ID for this?**

There is: `gen_ai.tool.call.id`. In OpenTelemetry traces of the Claude Python SDK tool runner (`client.beta.messages.tool_runner()`), that attribute on the tool's span holds a `toolu_` ID such as `toolu_01Fco8q4hEyZ4QFHvejscxZP`, and it joins three spans. The previous request's `gen_ai.output.messages` has the same ID on its `tool_call` part, and the next request's `gen_ai.input.messages` has it on the `tool_call_response` part.

Those two message attributes are recorded when `traces.content_mode` is set to `content`, so the matching parts show up on the request spans in that mode. SDK tracing is in beta, and attribute names can change between versions.